# Design note: a denial log for auto mode in Claude Code

**Goal.** Record which tool calls the auto mode classifier denies, using a command hook on the `PermissionDenied` event. Command hooks read their JSON input from stdin.

```bash
#!/bin/bash
jq -c '{tool_name, tool_use_id, reason, tool_input, mcp_server}' >> /path/to/denials.log
```

**Fields.** Claude Code supplies `tool_name`, `tool_input`, `tool_use_id`, and `reason` on top of the common input fields. The `mcp_server` object is present only when the denied tool is an MCP tool.

**Grouping.** Reports group entries by `reason`:

| `reason` text | Meaning |
| :- | :- |
| Square brackets, such as `[Irreversible Local Destruction]` | The classifier's verdict, naming the matched policy or rule. This form applies in most sessions, not all |
| Starts with `Auto mode could not evaluate this action and is blocking it for safety` | The classifier gave no verdict |
| `Classifier unavailable` | The classifier model was unavailable, or a server check failed or timed out |

Because verdicts can take other forms, the report keeps a group for unmatched text.

**Output.** The logger returns no JSON. The denial therefore stands and the model receives the original rejection message, exactly as with `retry: false`.

**Possible extension.** Returning `{"hookSpecificOutput": {"hookEventName": "PermissionDenied", "retry": true}}` makes Claude Code add a conversation message saying the model may retry the call. It does not undo the denial. The extension should skip the no-verdict group, since Claude Code disregards `retry: true` when the classifier's response didn't parse or a safety check separate from auto mode refused the classifier's request. In those denials the rejection message already advises the model to retry later or to move on.